**When a slow hook blocks a model switch**

If a model switch in Claude Code is blocked after a hook ran too long, the event involved is `PreModelSwitch`, where cancellation at the timeout stops the switch. Most other events treat a hook that ran out of time as having made no decision. In general, Claude Code cancels any command, HTTP or MCP tool hook that passes its time limit and throws away what it produced. That cancel-and-discard rule does not apply to a background command hook configured with `async: true`.